# Decision guide: which Salesforce org and login page for Claude Desktop

Claude Desktop connects to Salesforce through the Salesforce plugin and a managed MCP server entry that points at Salesforce's hosted MCP server. Three questions settle what to check beforehand and which values go into that entry.

**Is the org on Salesforce Government Cloud?**
If so, pause. Salesforce should confirm whether its hosted MCP servers are available there before you begin the setup.

**Production or sandbox?**

| | Production | Sandbox |
| - | - | - |
| Usage-based billing | Required by Salesforce before preparing the org | Not needed |
| Server URL | `https://api.salesforce.com/platform/mcp/v1/platform/headless` | `https://api.salesforce.com/platform/mcp/v1/sandbox/platform/headless` |
| Authorization server | `["https://login.salesforce.com"]` or a My Domain URL | The sandbox's login URL, such as `["https://test.salesforce.com"]` |

Choosing a sandbox also decides where the preparation happens. Registering Claude Desktop as an agent, copying its Consumer Key and activating the **Salesforce** MCP server are all done in the sandbox itself.

**Shared login page or My Domain?**
The authorization server value determines where users sign in. With `["https://login.salesforce.com"]` they land on the login page that Salesforce shares across orgs. To send them to your org's My Domain login page, enter that address in its place, for example `["https://yourorg.my.salesforce.com"]`. The choice is one or the other, because the field takes exactly one URL.